The maker of an AI code-review tool plans to move its clients onto a Claude model that requires data retention. Sales wants to keep offering business clients a no-retention option, and asks when it can start.

This is the case that offering zero data retention (ZDR) to end customers is meant for. A company offers ZDR to its eligible customers when it runs their requests on Claude models that require data retention.

The order is fixed. The company completes the setup, which includes accepting Anthropic's terms and checking which customers are eligible, before it offers any end customer ZDR on these models. One exception exists: if Anthropic has given the company a later date for a specific model, the steps for that model are due by that date instead. The later date may not apply to the terms, which might need to be accepted sooner.